**Briefing: What the Pega Blueprint Listing Claims**

**Subject.** Pega Blueprint, an application design tool powered by AI, has a listing in the Claude marketplace on claude.com, where it is offered as a connector for Claude. Its tagline reads "AI-speed application design, built on enterprise-grade best practices." The two halves of that phrase match the two groups of claims that the listing makes.

**Claims about speed.** The listing says that Blueprint accelerates delivery, starting at early discovery and ending at production go-live. It also asserts that teams using Blueprint go from an initial concept to a working application far faster than traditional design approaches allow.

**Claims about structure and control.** By the listing's account, governance and best practices stay front and center during that faster delivery. It sets Blueprint's designs against ad-hoc structure and says that they follow established architectural patterns. It adds that security and governance are part of the foundation and that the customer keeps control of the data.

**What happens to a design.** After Claude generates a design through the connector, the user can review it conversationally in Claude. The design can then be carried into the Pega Platform for build.

**Attribution.** The statements on speed, architecture, security, governance and data control all come from Pega Blueprint's marketplace listing, and its comparison with traditional design approaches is given without numbers.